Did an organization running Claude Haiku or Claude Sonnet have to request anything to get Opus-level limits? It did not. Whichever usage tier the organization was on, its limits for those two families matched the Claude Opus limits at that tier from June 26, 2026, and no action was required. This was part of the rate limit increase across the Claude API on that date.